**Q: I paused an otherwise healthy agent just so I could archive its session after a self-hosted Claude Managed Agents restore. Was that right, and can I unpause it?**

Pausing was the correct move. A `running` session refuses both archive and delete, and an `idle` session holding a queued message can refuse the archive. Pause the session's agent and retry when the agent reaches `paused`. Interrupting the session is the risky alternative, because the agent can then answer a queued message again.

Unpause the agent after your last archive and delete if two things hold: you read the agent list before the restore, and you neither noted that agent as `pausing` or `paused` nor archived it.